An operations engineer wants a gatekeeper in front of Claude's shell commands: wave through harmless ones, stop dangerous ones, check with a person on doubtful ones, and pause unattended jobs for later.

A Claude Code `PreToolUse` hook does this, because it runs before a tool call and controls whether it proceeds. Where other hooks use a top-level `decision` field, this one returns `permissionDecision` inside a `hookSpecificOutput` object:

```json
{
  "hookSpecificOutput": {
    "hookEventName": "PreToolUse",
    "permissionDecision": "ask"
  }
}
```

Four values exist. `"allow"` skips the permission prompt, with exceptions such as actions no mode auto-approves and reads from network paths. `"deny"` prevents the tool call. `"ask"` prompts the user to confirm. `"defer"` ends the turn so the tool can be resumed later, and it requires non-interactive mode with the `-p` flag, so it suits only the unattended jobs. Deny and ask permission rules are evaluated whatever the hook returns.